**Q: Coming from a hand-rolled loop: after I post a user message to a Claude Managed Agents session, do I have to prompt Claude again after every tool call?**

You don't. Once your user message is sent to the session as an event, Claude runs tools autonomously and streams the results back through server-sent events (SSE). The harness, which is the pre-built agent loop in Claude Managed Agents (beta), keeps the work moving. You can still step in while the agent runs, in two ways. Sending additional user events guides the agent, for instance by telling it which directory to look at next. Interrupting it lets you change its direction.